**A heavy chat user whose chat cost dropped away**

Femi tracks Claude adoption at a consultancy. One consultant talks to Claude every day, yet her chat line in his report has gone quiet and an unfamiliar line has appeared.

With `group_by[]=product` on the legacy Claude Enterprise endpoint `GET /v1/organizations/analytics/user_cost_report`, the new value is `chat_cowork_unified`. It stands for Chat and Cowork unified, meaning Cowork's features inside claude.ai chat. Chat and Cowork usage by a member who has it turned on is reported under this value instead of `chat` or `cowork`. Femi's report therefore has to count all three values to cover that activity across the firm.

He can pass `chat_cowork_unified` in the `products[]` filter only where Chat and Cowork unified is available. The request needs a key with the `read:analytics` scope, and `GET /v1/organizations/analytics/cost` is the endpoint for new integrations.